A developer at a laundromat franchise built a machine-troubleshooting assistant and has been promoted to run the whole Claude account. Her permissions let her send prompts and manage files, but account-wide requests are refused and the web console won't open.

She holds `roles/claude.user` in Claude Models on Google Cloud (Anthropic managed), which covers creating and changing workspace resources. Organization-level routes are different: they act on the Anthropic organization as a whole, not on one workspace. Among the three predefined IAM roles, `roles/claude.admin` (Claude Admin) alone carries the permissions checked on the organization, and it alone lets a person open the Claude Console. It also includes everything `roles/claude.user` allows. Someone with permission to change the project's IAM policy grants it on the project:

```bash
gcloud projects add-iam-policy-binding my-project-id \
  --member="user:you@example.com" \
  --role="roles/claude.admin"
```